**If I get our Claude Enterprise spend caps wrong at rollout, are we stuck with them?**

You are not locked in. Spend caps in Claude Enterprise can be changed freely, and each change applies from the point you make it. You set all three levels in your organization settings: the organization ceiling (the monthly total for the whole organization), group caps (per-member limits inherited by everyone in a group) and per-member overrides (individual limits). Your first numbers are a starting position to adjust as usage comes in, though a change that moves a group cap or the ceiling should be the budget owner's call.